Not every service that Claude calls from Slack has a secret to store. If one accepts requests without any credential, the step to take in Claude Tag is allowing its host. GitHub has its own path as well: the Claude Tag Bundle gets repositories added to it. In neither case do you create a Bundle credential with the Claude Tag API, the beta interface reserved for Claude Enterprise organizations.